**Methods beyond the seven and Claude Tag block entries**

HTTP has methods, `PROPFIND` among them, that aren't in the set of seven a Claude Tag domain entry can list. A Bundle's block entry built from an explicit list leaves such a method unblocked even when all seven values appear, as it acts only on what it names. Covering every method means sending no list: set `methods` (`http_methods` in Ruby, `Methods` in C# and Go) to `null`. The Claude Tag API is a beta restricted to Claude Enterprise organizations.

```json
{"match": {"hosts": ["example.com"], "methods": null}, "action": {"type": "block"}}
```